**Q: Any sample code for moving cache markers forward each turn in a computer use agent?**

Anthropic's May 2026 article on computer and browser use with Claude includes `set_trailing_cache_control`. It first strips every existing `cache_control` marker from the message content blocks. It then walks messages and blocks in reverse, marking the newest `tool_result` blocks as ephemeral until it has placed `max_breakpoints` markers, three by default. Clearing first helps keep a request within the API's limit of four breakpoints.

```python
def set_trailing_cache_control(messages, max_breakpoints=3):
    """Place up to `max_breakpoints` ephemeral cache_control markers on the
    most recent tool_result blocks, after clearing any existing markers."""
    for msg in messages:
        for block in msg.get("content", []):
            if isinstance(block, dict):
                block.pop("cache_control", None)

    placed = 0
    for msg in reversed(messages):
        for block in reversed(msg.get("content", [])):
            if placed >= max_breakpoints:
                return
            if isinstance(block, dict) and block.get("type") == "tool_result":
                block["cache_control"] = {"type": "ephemeral"}
                placed += 1
```